**Q: How do I find out what the rebalance review created in my connected systems? Do I need to ask?**

A: There is no need to ask. The portfolio-rebalance-review skill in Anthropic's Claude for Financial Advisors plugin has Claude report it unprompted, just before the closing follow-up directions and export question. The report names one saved portfolio, and a second only where the advisor asked for the current-against-proposed comparison. Each gets one line in the advisor's language rather than the tool's, with its name, so the advisor can find it later; the plugin has no tool that deletes it. Only writes that actually happened are covered. The skill treats this as a report, not a request, and Claude never softens it into asking whether that was alright.